# Questions about starting a Claude Code cloud scheduled task

Cloud scheduled tasks, formerly routines, run a saved prompt automatically in a Claude Code cloud session. They are in research preview on Pro, Max, Ultra, Team, and Enterprise plans.

**Does it matter where I create one?**
The web, the Desktop app, and the CLI can all create tasks, and a task made in any of them is listed in all three. In the CLI, the command is `/schedule`.

**Where is the dialog in the Desktop app?**
Open the **Code** tab and click **Scheduled**, found in the sidebar, in its **More** menu, or among the tabs in **Your library**. **New task** or **New** then opens **New scheduled task**. In a browser, start from claude.ai/code/routines.

**A menu appeared before the dialog. What do I pick?**
For a Desktop app menu offering **Local** and **Cloud**, pick **Cloud**. For a menu containing **Set up manually**, pick that entry.

**Can I leave the repository blank?**
Not if the **Repository** row says **Picking a repository makes this a Claude Code task** and you want Claude Code in a cloud session. With no repository and only a schedule trigger, the result in that case is a scheduled task for claude.ai chat.

**Is the model chosen for each run?**
No. The choice in the prompt input's model selector applies to all runs of the task.

**How do I change effort?**
For a Claude Code task whose model offers effort levels, the same selector has an **Effort** entry showing the current level, and selecting another level changes it. No levels are offered under the selector's **Default** option.